**How to export a month of token usage that holds still**

These steps use `GET /v1/organizations/analytics/usage` (Get Token Usage By Dimension) in the Claude API. It is a beta endpoint that requires the `read:analytics` scope or an Admin API key, and organizations with HIPAA readiness enabled receive a 400 error.

1. **Find the watermark.** Send a request and read `data_refreshed_at`, the RFC 3339 timestamp of the export that served the response. Data after that moment is incomplete. A null value, with empty `data`, means that no export covers any part of your range yet.

2. **End the range at or before it.** Set `ending_at` to the watermark or earlier for stable results.

   ```bash
   curl -G https://api.anthropic.com/v1/organizations/analytics/usage \
       -H 'anthropic-version: 2026-10-21' \
       -H 'anthropic-beta: analytics-usage-cost-2026-08-24' \
       -H "Authorization: Bearer $ANTHROPIC_API_KEY" \
       -d 'starting_at=2026-09-01T00:00:00Z' \
       -d 'ending_at=2026-10-01T00:00:00Z' \
       -d 'group_by[]=model'
   ```

3. **Fetch every page.** While `has_more` is true, send the opaque `next_page` cursor as the `page` parameter and leave all other parameters unchanged. On the last page `has_more` is false and `next_page` is null. An HTTP 410 means that the cursor expired after a data refresh, so start again from the first page.

4. **Record the period from the row.** A row's `starting_at` is the inclusive start of what it covers, in UTC. With a time-bucket width it is the start of the bucket. Without one it is your requested `starting_at` rounded down to the hour.

5. **Export again later.** Data typically refreshes every 4 hours, and late events and reconciliation can revise values until about 7 days after the end of the calendar month in which the usage falls. Figures for October 1 can change until about November 7.